An operations analyst called Mei removes a batch of retired training handouts from Claude projects each quarter. Her job sends many requests at once, the replies arrive out of order, and she cannot tell which reply belongs to which handout.

Each request goes to the Compliance API's Delete project document endpoint in the Claude API, which permanently hard-deletes one project document identified by `document_id`. The response names that document. Its `claude_project_document_id` field is a string holding the ID of the project document that was deleted.

Mei updates the job to read `claude_project_document_id` from every successful response and mark the matching row in her list as finished. The response also has an `id` field with the same value, but it is deprecated, so she leaves it alone.